Imagine inspecting only the first few events of a Claude API response and then dropping the rest. The Anthropic TypeScript SDK supports this through Server-Sent Events (SSE) streaming. Await a message request that has `stream: true`, iterate over the result with `for await`, read each event's `type`, and leave the loop with `break` once enough has arrived. The other way to cancel is `stream.controller.abort()`.

```typescript
const client = new Anthropic();

const stream = await client.messages.create({
  model: "claude-opus-5-6",
  max_tokens: 1024,
  messages: [{ role: "user", content: "Explain how bread rises." }],
  stream: true
});

let seen = 0;
for await (const messageStreamEvent of stream) {
  console.log(messageStreamEvent.type);
  if (++seen === 5) break;
}
```